# Raw Audio and Video Types in the Zoom Video SDK for Windows

The partner-built Zoom plugin in Anthropic's `knowledge-work-plugins` repository includes an API reference for the Zoom Video SDK for Windows. That reference describes raw media with two C++ interfaces, one for audio and one for video, plus a delegate that hands video frames to an application.

## Audio: `AudioRawData`

An `AudioRawData` object wraps a block of audio samples. `GetBuffer()` returns a 16-bit PCM buffer, and `GetBufferLen()` gives its length in bytes. `GetSampleRate()` reports the rate in Hz. `GetChannelNum()` returns the channel count, where 1 means mono and 2 means stereo. `GetTimeStamp()` supplies a timestamp.

## Video: `YUVRawDataI420`

A video frame can be read plane by plane or as a whole. `GetYBuffer()`, `GetUBuffer()` and `GetVBuffer()` each return one plane, and `GetAlphaBuffer()` returns an optional alpha channel. `GetBuffer()` returns the full YUV buffer, and `GetBufferLen()` gives its length.

The frame also describes itself. `GetStreamWidth()` and `GetStreamHeight()` give its dimensions, and `GetRotation()` returns 0, 90, 180 or 270. `GetSourceID()`, `GetTimeStamp()` and `IsLimitedI420()` complete the metadata. Three methods handle reference counting: `CanAddRef()` and `AddRef()` return `bool`, and `Release()` returns `int`.

## Delivery: `IZoomVideoSDKRawDataPipeDelegate`

This delegate has only two callbacks. One carries a frame and the other carries a status, which is either `RawData_On` or `RawData_Off`.

```cpp
class IZoomVideoSDKRawDataPipeDelegate {
public:
    virtual void onRawDataFrameReceived(YUVRawDataI420* data) = 0;
    virtual void onRawDataStatusChanged(RawDataStatus status) = 0;
};

enum RawDataStatus {
    RawData_On,
    RawData_Off
};
```